**Picking up an earlier workflow run (TypeScript Agent SDK)**

A dynamic workflow, the subagent-orchestrating script that the `Workflow` tool runs in Agent SDK v0.3.149 and later, can be resumed from a prior invocation. Finished `agent()` calls typically come back from cache if their inputs haven't changed, though caching is usual rather than guaranteed, and every other call executes live. To resume, put the earlier invocation's run ID in `resumeFromRunId`. A run ID from a different session can't be used, because resuming is limited to the same session.

```typescript
resumeFromRunId?: string;
```